The nightly data dump from a packaging line quit running some days ago, and no one noticed. An operations analyst investigating a defect sees an empty stretch in the timeline and assumes nothing happened on those days.

The `inspection-to-capa` skill in Anthropic's Claude for Manufacturing plugin is written to catch this mistake. It tells Claude to check the freshness of every export before correlating on it, and to state the coverage window of each source in the evidence appendix. The coverage window is the span of time a source's data actually includes.

The skill explains why: a scheduled export that silently stopped produces a timeline with a hole in it, and "the hole looks like an absence of evidence rather than an absence of data." With the windows listed, the analyst can see where the packaging data ends.